Landlords who use a property-maintenance app get the same notification, "Your assistant has stopped," whether a job is over or a repair order is waiting for approval. The app runs on Claude Managed Agents, and its developer wants the message to say what to do next.

The `session.status_idle` event carries that information in its `stop_reason` field, which explains why the session stopped and what type of further action the user must take. The value is an object, and its `type` can come with an `event_ids` array:

```json
{
  "stop_reason": {
    "event_ids": [
      "sevt_123"
    ],
    "type": "requires_action"
  }
}
```

The notification code should branch on `stop_reason.type`. With `"requires_action"`, the session is blocked on a `user.tool_confirmation` or `user.custom_tool_result` event, so the app can ask the landlord for a decision. With `budget_reached`, the session has paused at its spending cap.